Beatrix is a product designer who edits front-end code in the Claude desktop app and never opens a terminal. A developer recommended an add-on for commits and sent typed commands, and she wants a way to do it by clicking.

The desktop app's **Code** tab has a plugin browser for Claude Code, available in a local or SSH session. She clicks the **+** button next to the prompt box and selects **Add plugins**. If the menu shows **Plugins** instead, she selects **Plugins**, then **Browse plugins**. If **Browse plugins** is missing, she selects **Manage plugins**.

The browser opens with the plugins from her marketplaces. She finds the one she wants, such as `commit-commands`, and selects it. Last, she chooses a scope, which decides where the plugin is enabled: her user account, this project, or local-only.